**Thinking as a building block for Claude API agents**

On supported models such as `claude-opus-5-5` and `claude-sonnet-5-5`, thinking is the stable Claude API feature that lets Claude reason through a problem before it answers. An agent can apply it in two places: between one tool call and the next, and across turns, where earlier reasoning is carried forward. A small inventory agent is one example of this design. Each request of the agent's tool loop has its own `max_tokens`, a hard limit on thinking and text together, and a limit that is too low cuts off the answer.